**My Claude 4.6 stream died halfway through a long answer. Do I have to start over?**

Usually not. For Claude 4.6 and later models, an interrupted Messages API stream can be recovered by capturing and resuming:

1. Save all the content you successfully received before the error.
2. Send a new API request with a user message that contains the partial response and tells the model to continue.
3. Resume streaming and receive the rest of the response from the point of interruption.

Two limits apply. You resume from the most recent text block, because tool use and thinking blocks can't be partially recovered. If the stream uses structured outputs or strict tools, discard the partial output and send the request again.